**Can I defer all my tools? I'm getting `At least one tool must have defer_loading=false`.**

*I'm using tool search on the Claude API and looped over my whole tool list to mark everything as deferred.*

No, a request can't defer every tool. This error appears when each tool in the request has `defer_loading: true`, the setting that leaves a tool for tool search to load inline. Remove `defer_loading` from at least one tool to clear it.

Your loop probably caught the tool search tool along with the rest, and that tool should never be deferred. Exclude it from the loop. Once its definition no longer carries `defer_loading: true`, the request has a non-deferred tool.